**We're switching from the Google-run Claude offering to the Anthropic-run one. What replaces our `:streamRawPredict` calls?**

A field in the request body replaces them. `:streamRawPredict` is the separate streaming endpoint of Claude Models on Google Cloud (Google managed), so on that offering the URL you call is what selects streaming. Claude Models on Google Cloud (Anthropic managed) turns streaming on through the body, so add this field to each request that should stream:

```json
"stream": true
```

If you ever move in the opposite direction, the change reverses: streaming requests to the Google managed offering go to the URL that ends in `:streamRawPredict`, while its other URL ending is `:rawPredict`.